The transcript an advisor model reads is not prompt-cached between consultations unless you opt in. With the beta advisor tool on the Claude Messages API, where an executor model asks an advisor model for guidance, opting in means choosing a `ttl` of `"5m"` or `"1h"` and placing it in an `ephemeral` object on the tool definition. That object is the value of `caching`, which is `null` by default. Here it is as a Python dictionary for the `tools` list:

```python
advisor_tool = {
    "type": "advisor_20260301",
    "name": "advisor",
    "model": "claude-opus-4-8",
    "caching": {"type": "ephemeral", "ttl": "1h"},
}
```